**`last_poll_at` and `last_poll_age_ms` before the first successful poll**

`last_poll_at` and `last_poll_age_ms`, two fields in the `/healthz` body of a Claude Code self-hosted runner, are both `null` until the first poll succeeds. The runner executes cloud sessions on your hosts in a self-hosted environment (public beta on Team and Enterprise plans). A runner that has never polled successfully reports no poll age, so also alert on the Prometheus metric `claude_code_self_hosted_runner_poll_errors_total` to catch polls that fail from the start.